**Q: There's no "Connect tokens" section on my MCP tunnel's page in claude.ai. Does that tell me anything?**

It tells you the tunnel is a research preview tunnel. Any one of these signs on the tunnel's page in claude.ai identifies one:

- a **Beta** badge
- **Beta token**
- the absence of a **Connect tokens** section

You don't need all three, so the missing section is enough on its own.

Since you already have such a tunnel, read the "Upgrading from research preview" guidance first, before you do anything with a release of the Claude Enterprise MCP tunnel stack. Leaving research preview is covered separately from "Upgrade to a new release", which is the procedure for moving an install to a later release.